The values `2026-10-21` and `managed-agents-2026-04-01` both appear as header values in the sample call that fetches a Managed Agents session from Amazon Bedrock. The date `2026-10-21` is sent in `anthropic-version`, a header typed as a string. The label `managed-agents-2026-04-01` is sent in `anthropic-beta`, a header typed as an array of `AnthropicBeta` values. Neither header is marked as required on this operation, which is the beta Claude API endpoint named Get Session (Amazon Bedrock).